Before leaving on Friday, a data engineer pastes six links into a notes file so that she can reopen the same reference pages in her Code session on Monday.

In Claude Desktop on third-party (3P) 20.3155.0 or later, the built-in browser makes the notes file unnecessary. The app keeps the open tabs of a Code session on the device, encrypted. They come back when she opens that session's **Browser** pane again within 7 days, so a weekend is covered and a two-week vacation is not.

Some conditions apply. The app keeps the tabs under the default **Keep cookies** setting in the pane's menu, but not after she selects **Until quit**. It doesn't keep them in a HIPAA-ready organization on the Enterprise Admin Console. The saved tabs are also deleted after an administrator turns off the built-in browser.